`client.beta.organization.apps.projectTagKeys.values` is the beta sub-resource in the Anthropic TypeScript SDK that handles the values of a project tag key. `create` sends a POST and returns a `BetaProjectTagValue`, and `list` sends a GET and returns a `BetaProjectTagValuesPageCursor`. Both take `projectTagKeyID` first and a parameters object second, and both use /v1/organizations/apps/project_tag_keys/{project_tag_key_id}/values. The name `client` below refers to an SDK client.

```ts
const value = await client.beta.organization.apps.projectTagKeys.values.create(
  projectTagKeyID,
  { ...params },
);
const values = await client.beta.organization.apps.projectTagKeys.values.list(
  projectTagKeyID,
  { ...params },
);
```